Answering requests, defining IAM permissions and crediting usage to a Marketplace subscription are three jobs spread over two services in Claude Models on Google Cloud (Anthropic managed). The first two jobs fall to `claude.googleapis.com`, which is why calls from a project that lacks it fail. Usage attribution falls to `anthropic-managed-claude.cloudpartnerservices.goog`. A person allowed to enable services on the project turns on the pair once, and does the same for each other project that will make calls.